# Worked Example: Wrapping a Large API in Python

Suppose a developer asks Claude to expose a SaaS API with about 200 endpoints as a Model Context Protocol (MCP) server, and mentions that the team writes Python. The `build-mcp-server` skill from the mcp-server-dev plugin leads to these recommendations.

**Tool pattern.** Two hundred endpoints falls in the skill's "dozens to hundreds" range. The skill says one tool per operation would flood the context window and degrade model performance at this size, so it prescribes Pattern B, search + execute. The whole catalog stays inside the server, and only two tools are exposed:

```
search_actions  — Given a natural-language intent, return matching actions
                  with their IDs, descriptions, and parameter schemas.
execute_action  — Run an action by ID with a params object.
```

**Refinement.** The developer expects four operations to account for most use. That fits the hybrid design, in which the 3–5 most-used actions become dedicated tools while the long tail remains behind search/execute. The server would then expose six tools.

**Framework.** Because the team already has a language in mind, Claude is told to go with it; the TypeScript SDK and FastMCP produce identical wire protocol. For Python the skill recommends FastMCP 3.x, which is decorator-based and has very low boilerplate. The package is jlowin's `fastmcp` on PyPI, distinct from the frozen FastMCP 1.0 inside the official `mcp` SDK.

**Extras.** The developer also asks about making API docs browsable and adding a canned workflow. Neither has to be a tool. Resources, which the host app rather than Claude triggers, expose docs, files or data as context, and Prompts give users canned workflows through slash commands. The skill notes that most servers never need these primitives.